A game studio uses agents to convert localization files, hosted with self-hosted Claude Managed Agents on Kubernetes. Before returning to the earlier release, the build engineer wants to be sure that half-finished conversions in dormant sessions aren't swept away, and wants the usual expiry back later.

The control is `dispatcher.retentionDays` in the sandbox values files. It governs idle cleanup, which deletes a session's `/workspace` files after the session has been idle for a set time. Cleanup should be off for every rollback, because on 0.17.x or earlier, and after any restore, it can delete files that are still needed.

1. Look through the new release's sandbox values files and write down any `dispatcher.retentionDays` value, so the limit can be put back later.
2. Change the value to `0` in each file that sets it, old and new alike.

Editing both sets keeps cleanup off whichever release starts.